A solo tax practitioner hears colleagues mention an AI assistant from Thomson Reuters and wants to know what it is and what runs underneath it before she tries it. The product is CoCounsel, Thomson Reuters' AI platform, which helps legal and tax professionals synthesize expert knowledge and deliver comprehensive advice to clients. According to Anthropic's customer case study, Thomson Reuters uses Claude in Amazon Bedrock as part of its strategy to power CoCounsel. That wording matters: Claude is described as one part of the strategy, accessed through Amazon Bedrock from AWS, which is the partner named in the case study. Anthropic lists Thomson Reuters as a large company in the legal industry, located in North America, and lists the Anthropic product involved as the Claude Platform.